During code review I argued that our try/except is enough protection, because malformed JSON has to raise. We use the Claude Python SDK with eager tool-input streaming. Am I right?

Unfortunately not. With `eager_input_streaming: true`, the Claude API streams a tool's input unvalidated, and both the Python and TypeScript SDKs assemble it with a tolerant partial-JSON parser. Such a parser often returns a silently truncated object instead of raising. An unescaped quote inside a string ends that string early, and trailing garbage is dropped. A `write_file` call could therefore arrive looking like a normal object while its `contents` stops short.

Keep the try/except, since JSON that cannot be parsed at all does still raise. But never rely on an exception: always validate the parsed input against the tool's schema before running the tool.